**Specifying interface states from the events of a thinking stream**

An interface that shows summarized thinking from the Claude API (requested with `thinking={"type": "adaptive", "display": "summarized"}`) can be specified as a few states driven by two event types. In the Anthropic Python SDK, `content_block_start` marks a new block and names its kind in `event.content_block.type`, while `content_block_delta` delivers the next piece of content in `event.delta`.

| State | Entered when | What the screen does |
|---|---|---|
| Waiting | The request is sent | Shows an activity indicator |
| Summarizing | A block of type `thinking` starts | Appends summary text |
| Answering | A block of type `text` starts | Appends answer text |

Two paths through the table are valid. The full path is Waiting, Summarizing, Answering, which matches the labeled output `[thinking]` followed by `[text]`. The short path jumps from Waiting to Answering, and it occurs when Claude skips thinking.

No state should treat silence alone as failure. A stream can lack new thinking output for three normal reasons: thinking was skipped, a pause fell between two large bursts, or the model is one that delivers its summary only once reasoning has ended.

That last reason depends on the model. The version 5 Opus, Sonnet and Haiku models that support the feature are `claude-opus-5`, `claude-opus-5-5`, `claude-opus-5-6`, `claude-sonnet-5`, `claude-sonnet-5-5`, `claude-sonnet-5-6` and `claude-haiku-5-5`. Among them, Claude Opus 5.6 and Claude Sonnet 5.6 are the two whose summary comes after the reasoning, so keep the activity indicator visible until the first summary or answer text arrives.